**Planning error handling around a threaded agent**

When writing error handling for an agent on Claude's message threads (beta) with the SDK thread helper, plan to catch two codes yourself: `thread_unsupported_request` and `thread_fingerprint_mismatch`. The helper lets both through. Three others are dealt with inside the helper when a continue request returns them, namely `thread_continue_in_flight`, `thread_already_continued` and `thread_not_found`. For those, the full conversation is sent one more time in a fresh create request. That single resend is called a replay.